**What still works with `mail.delete` disabled**

Disabling `mail.delete`, the administrator setting that stops Claude for Outlook from deleting mail, leaves other mailbox work intact. Claude can still archive, file, flag, and draft mail, and users can go on deleting mail themselves in Outlook. To verify the setting, wait until the update reaches Outlook and ask Claude to delete a test email. Claude answers that an administrator has turned off deleting.